`httpx2` is the HTTP library underneath v1 of the Anthropic Python SDK. It is an API-compatible fork of `httpx` maintained by the Pydantic team. When migrating from `0.x` to v1, any `httpx` object that code passes to the SDK or receives from it must come from `httpx2`. Either alias the import or rename the references, and change type annotations from `httpx.X` to `httpx2.X`.

```python
import httpx2 as httpx
from anthropic import Anthropic

client = Anthropic(timeout=httpx.Timeout(60.0, connect=5.0))
```